**My parser grabs the first content block expecting a tool call and sometimes finds a sentence. Is the Claude API misbehaving?**

That's normal. With `tool_choice` at `auto`, which every Claude model supports, Claude often tells the user what it's doing before it calls a tool. The assistant `content` array in the Messages API can then hold a `text` block ahead of the `tool_use` block:

```json
{
  "role": "assistant",
  "content": [
    {
      "type": "text",
      "text": "I'll help you check the current weather and time in San Francisco."
    },
    {
      "type": "tool_use",
      "id": "toolu_01A09q90qw90lq917835lq9",
      "name": "get_weather",
      "input": { "location": "San Francisco, CA" }
    }
  ]
}
```

Find tool calls by checking each block's `type` for `tool_use`, because position alone won't identify them. The leading text helps users follow what Claude is up to.